**Q: Scrolling through long Claude Code conversations is driving me a bit mad, and I just closed a session tab in VS Code by accident. Any shortcuts I'm missing?**

A: Claude Code 2.1.139 added several. The `/scroll-speed` command tunes mouse wheel scroll speed and gives a live preview as you adjust it. In transcript view, `?` shows keyboard shortcuts, `{` and `}` jump between user prompts, and `v` toggles the shortcut panel.

For the lost tab, press Cmd/Ctrl+Shift+T in VS Code, which reopens the most recently closed session tab. That shortcut is configurable through `claudeCode.enableReopenClosedSessionShortcut`.